Every time a new dental-supply wholesaler signs up for her order-assistant product, Priya assumes she has to find the credential of the exact workspace that wholesaler will use before she can register them. Her signup script spends most of its lines matching customers to credentials.

That matching is unnecessary. When a company offers Enterprise Frontier Safeguards (EFS) to its customers on Claude Platform, the calls that bring a customer on board are called onboarding calls, and they are the user profile calls and the eligibility list calls. These calls accept a credential for any workspace, provided the workspace belongs to the organization that carries the customers' traffic. Priya can run every signup with one such credential.

Messages API requests are different: each one goes through the workspace its credential acts on, so she still has to pick the right workspace for those.